Inside a furniture-assembly help chat sits a small function that strips Claude's reasoning out of the history whenever the app falls back from Claude Sonnet 5.6 to Claude Sonnet 5.5. Its author assumed the older model would otherwise be billed for content it can't use.

The function can be deleted. When a router, rollback or fallback moves a conversation to or from Claude Sonnet 5.6, the application should keep sending the full history, including the thinking blocks that hold earlier reasoning. The API drops any blocks the target model can't read and doesn't bill for them. Claude Sonnet 5.5 can't read Claude Sonnet 5.6's blocks, since reasoning from Sonnet 5.6 carries over only to Claude Opus 5.6.

Keeping the history whole also pays off on the way back. If the customer's chat returns to Claude Sonnet 5.6, that model reads its own blocks again.